**`unstable_v2_resumeSession()`**

`unstable_v2_resumeSession()` resumes an existing session by ID. It belongs to the V2 session API of the TypeScript Agent SDK, which exists through 0.2.x and was removed in 0.3.142. The function takes a session ID string and an options object with `model`, and returns an `SDKSession`, the V2 conversation object.

```typescript
function unstable_v2_resumeSession(
  sessionId: string,
  options: {
    model: string;
    // Additional options supported
  }
): SDKSession;
```

The returned session is driven with `send()` and `stream()`, and its messages can refer back to earlier turns, such as a number that Claude was told to remember.